**Why the input shows up among the results**

The results screen of a birdwatching survey tool shows three entries, although the agent wrote only two reports. The extra entry is the sightings log that the volunteer supplied at the start.

This is expected in Claude Managed Agents (beta). When `client.beta.files.list` is scoped to a session with `scope_id`, the result mixes the agent's output files from `/mnt/session/outputs/` with the input files mounted into that session through `resources`. Each entry has a `downloadable` field, and a download loop over `files.data` checks it before doing anything else. In TypeScript:

```typescript
const files = await client.beta.files.list({
  scope_id: session.id,
  betas: ["managed-agents-2026-04-01"],
});
for (const f of files.data) {
  if (!f.downloadable) continue; // the list also holds mounted files
  const resp = await client.beta.files.download(f.id);
}
```

With that first line in the loop, the tool skips entries that are not downloadable and fetches the rest.